**Q: If one Claude model charges double per token, my tasks cost double on it. Correct?**

No. Per-token price lists don't predict how Claude models rank on real cost. The figure to compare is cost per completed task, measured on your application's own traffic, and the candidates should include the larger model running at reduced effort.

One of Anthropic's coding subsets shows the gap. A model with twice the token prices of the tier below it was run at `low` effort. It matched that lower-tier model at its default effort, and it cost only about 7% more per solved task, nowhere near double. That result is directional and comes from one subset, so run each model and effort combination on your own tasks and rank them by what a finished task costs.